**Q: We just closed an acquisition, and a colleague said the corporate-legal plugin can track the post-closing legal work. How do I get it started?**

Use the integration-management skill in the corporate-legal plugin, which is part of Anthropic's claude-for-legal repository. The skill is a post-closing M&A integration tracker, and its Mode 1 sets the tracker up:

```
/corporate-legal:integration-management --init [--deal [code]]
```

Initialization runs in three steps. The skill has Claude load the deal context, then read whatever deal inputs you can provide, such as the purchase agreement, and then build a workplan phased across Day 1, Day 30, Day 90 and Day 180. The bracketed `--deal` argument is optional and takes the deal's code.